Building a code generator for an internal client library, an engineer at a parcel-locker company plans one access constant per endpoint. She also intends to expose every endpoint she finds, assuming that all of them will work for her company.

Both assumptions need adjusting for Claude Models on Google Cloud (Anthropic managed). Its IAM reference maps 118 routes to 74 permissions, so several routes can share one: `files.get` authorizes both `GET /v1/files/{file_id}` and `GET /v1/files/{file_id}/content`. Her table should map each route to a single permission and allow repeats.

Permissions are written in the short form `resource.verb`, as in `messages.create`. The `get` and `list` verbs are the read-only ones, which lets the generator tag read-only calls by verb.

Appearing among the 118 routes doesn't guarantee availability. Some routes might not be available to a given organization, so she checks feature support before exposing an endpoint.